**Installation step of the LlamaIndex "Multi-modal" notebook**

The Claude Cookbook notebook "Multi-modal", published in March 2024, begins by installing five Python packages, each with its own `%pip install` line. They are `llama-index`, `llama-index-multi-modal-llms-anthropic`, `llama-index-embeddings-huggingface`, `llama-index-vector-stores-qdrant` and `matplotlib`. The notebook then uses LlamaIndex's `AnthropicMultiModal` class to send images to Claude, and it uses `matplotlib` to display the sample images.

```
%pip install llama-index
%pip install llama-index-multi-modal-llms-anthropic
%pip install llama-index-embeddings-huggingface
%pip install llama-index-vector-stores-qdrant
%pip install matplotlib
```